**Letting the Claude Code GitHub Action act as your own GitHub App**

To have the Claude Code GitHub Action push commits and post comments as a GitHub App you created, the workflow first generates an app token. It does so with `actions/create-github-app-token@v2`, in a step given `id: app-token`, and then passes the result to `anthropics/claude-code-action@v1`:

```yaml
github_token: ${{ steps.app-token.outputs.token }}
```

The token step needs the app's ID for `app-id` and the text of the downloaded `.pem` file for `private-key`. Save those as repository secrets named `APP_ID` and `APP_PRIVATE_KEY`, and reference them in that step:

```yaml
app-id: ${{ secrets.APP_ID }}
private-key: ${{ secrets.APP_PRIVATE_KEY }}
```